**Appending a prompt on runners older than v2.1.283**

A wrapper script in a Claude Code self-hosted environment (public beta, Team and Enterprise plans) cannot safely add inline prompt text after the runner's own arguments until v2.1.283. Before v2.1.281, putting `--append-system-prompt` after `"$@"` silently overwrites the control plane's prompt with the wrapper's text. On v2.1.281 and v2.1.282 the command stops instead, printing `Cannot use both --append-system-prompt and --append-system-prompt-file`. An operator on any of these versions should update first, or move the added instructions to `CLAUDE.md` in the runner image.